Claude Fable 5.1 showed no sensitivity to the output cap, the per-turn token limit, on a SWE-bench Pro sample that Anthropic ran on August 26, 2026. At its default effort, the model solved 94 of 100 problems with a 16,384-token cap and 94 of 100 with a 64,000-token cap, in one run per cap. The sample is a stratified subset of a 482-problem set, and its scores are not comparable with scores on that larger set.